**How to set up automatic deletion of inactive Claude Tag sessions**

Since an Anthropic announcement dated December 4, 2026, Enterprise organizations have been able to delete Claude Tag sessions together with their transcripts. One of the two available routes is automatic deletion after a set period of inactivity; the other is one-at-a-time deletion through a beta Compliance API endpoint. This guide covers the automatic route.

**Before you start**

Know what deletion does, because it cannot be undone. When a Claude Tag session is deleted:

- Any work still running in the session stops.
- Output that has not been saved yet is lost.
- The session cannot be restored.

The transcript goes with the session, so save anything you need from a session before it is deleted.

**Steps**

1. Confirm that the organization is on an Enterprise account, the account type the feature was announced for.
2. Open Organization settings.
3. Go to Data and privacy.
4. Find the setting named "Retention period for Claude Tag sessions".
5. Set the period you want.

**What happens next**

With a period in place, the setting can delete Claude Tag sessions that stay inactive longer than that period. Anthropic presents deletion as a way for Enterprise organizations to keep only what they need, and the retention period is how an organization applies that to inactive sessions without removing each one individually.